**Q: When I reconnect an authorization server in Claude Tag, I can always put it back in whatever bundle it was in, right?**

Not always. The **Access bundle** list in the **Connect an authorization server** dialog doesn't include every bundle. For example, it omits the **Organization** bundle, along with the bundles Claude Tag makes for a single channel, workspace, or connector. If your server currently sits in a bundle like that, it has to go into a different one when you connect it again. The move has two effects: the `profile_id` in the connection's tokens changes, and the places where the connection applies can change too. Check whether the bundle is offered before you remove the server.